A new engineer inherits a property management app whose previous owner set up several AI assistants for maintenance tickets and lease questions. Their IDs were kept in a sticky note that is now lost, and the engineer needs to see which ones exist before starting any new runs.

In Claude Managed Agents (beta), an agent is the object created with `POST /v1/agents` that holds `model`, `system` and `tools`, and a session needs an agent that already exists. A `GET` request to the same path lists agents. Over raw HTTP with cURL, it uses the common Managed Agents headers, including the `managed-agents-2026-04-01` beta header.

```bash
curl https://api.anthropic.com/v1/agents \
  -H "Content-Type: application/json" \
  -H "x-api-key: $ANTHROPIC_API_KEY" \
  -H "anthropic-version: 2026-10-21" \
  -H "anthropic-beta: managed-agents-2026-04-01"
```